`anthropics/anthropic`, Anthropic's Terraform provider, handles failed creates cautiously. When a server error comes back or the connection drops, it leaves most create requests unretried, because a second request could make a duplicate. Terraform state, the file in which Terraform tracks what it manages, can then be incomplete: the object might have been created on the platform and never recorded. An interrupted `terraform apply` can leave the same gap.